# Worked Example: The `CommandHandler` Class for Zoom Commands on Linux

The partner-built Zoom plugin in Anthropic's knowledge-work-plugins repository wraps the Zoom Video SDK command channel, which carries custom messages between session participants, in a C++ class called `CommandHandler`. It points to Zoom's videosdk-linux-raw-recording-sample GitHub repository as the official sample.

The class header opens with two SDK headers and GLib, followed by the namespace macro:

```cpp
#include "zoom_video_sdk_api.h"
#include "zoom_video_sdk_interface.h"
#include <glib.h>
#include <string>
#include <functional>

USING_ZOOM_VIDEO_SDK_NAMESPACE
```

The public methods fall into groups. `SendToAll` and `SendToUser` send commands and must be called from the GLib main thread, while `SendToAllFromBackground` is the thread-safe option. `IsConnected` reports connection status. `OnCommandReceived` and `OnConnectResult` are called by the application's SDK delegate, the object that receives SDK callbacks. `SetMessageHandler` stores a `std::function<void(IZoomVideoSDKUser*, const std::string&)>` for incoming commands.

`SendToAll` shows the sending pattern:

```cpp
bool CommandHandler::SendToAll(const std::string& command) {
    if (!m_cmdChannel) {
        m_cmdChannel = m_sdk->getCmdChannel();
    }

    if (!m_cmdChannel) {
        printf("[CMD] Command channel not available\n");
        return false;
    }

    ZoomVideoSDKErrors err = m_cmdChannel->sendCommand(nullptr, command.c_str());
    if (err == ZoomVideoSDKErrors_Success) {
        printf("[CMD] Sent to all: %s\n", command.c_str());
        return true;
    }

    printf("[CMD] Send failed: %d\n", err);
    return false;
}
```

The constructor leaves the `IZoomVideoSDKCmdChannel*` as `nullptr`. It is fetched lazily from `IZoomVideoSDK::getCmdChannel()` on the first send, then checked for null before use. The method returns `true` only when `sendCommand()` returns `ZoomVideoSDKErrors_Success`; any other value is printed as a failure.